Getting Claude's text back in Rust happens inside an async function, here one that returns `anthropic::Result<()>` so that `?` can pass errors up. The beta `anthropic` SDK for the Claude API needs a model name, a list of messages and a `max_tokens` value for the request, and `MessageCreateParams::new` accepts exactly those three.

```rust
use anthropic::Client;
use anthropic::types::messages::{MessageCreateParams, MessageParam};

#[tokio::main]
async fn main() -> anthropic::Result<()> {
    let client = Client::from_env()?;
    let question = MessageParam::user("Name three rivers in Spain.");
    let params = MessageCreateParams::new("claude-opus-5-6", [question], 16000);
    let message = client.messages().create(&params).await?;
    println!("{}", message.text());
    Ok(())
}
```